Cowork and Code sessions gained an optional way to work with websites on Sep 17, 2026, for organizations that route model inference through a provider they configure themselves. Admins are the ones who switch it on. Anthropic's Claude changelog recorded the release under the heading "Built-in browser now available in Claude Desktop on third-party (3P)", and the feature is the built-in browser in that version of the desktop app.